Ravi wants detailed traces from the performance team's Claude Code sessions and none from the mobile team, where a few developers have switched tracing on in their own shells. Both teams sign in through a Claude apps gateway.

The gateway's managed policies, assigned by identity provider group, control this with `CLAUDE_CODE_ENHANCED_TELEMETRY_BETA`, which traces require on each client. Ravi sets it to `1` only in the performance team's policy:

```yaml
env:
  CLAUDE_CODE_ENHANCED_TELEMETRY_BETA: "1"
```

In the mobile team's policy he sets it to `0`, which keeps that group's clients from sending traces even when a developer sets the variable locally:

```yaml
env:
  CLAUDE_CODE_ENHANCED_TELEMETRY_BETA: "0"
```

Omitting the variable has a different effect. A policy that doesn't set it inherits the value from the `match: {}` catch-all policy if that policy sets one, so a `1` there would reach every policy that doesn't set its own value.